**How to align SCIM and SAML emails for Claude in Google Workspace**

These steps are for Claude Enterprise plans and Console organizations where SCIM provisioning (which creates seats) and SAML single sign-on (SSO, which handles login) send different emails from Google Workspace. Team plans lack SCIM provisioning and are unaffected.

**1. Point every mapping at the primary email**

- Under Apps → Web and mobile apps → [Claude app] → Auto-provisioning → Attribute mapping, map the email attribute to `primaryEmail`.
- Under SAML → Service provider details, set Name ID to Basic Information → Primary email. Name ID determines the email sent at login and is separate from the attribute mapping section. A custom schema field or alias there may send a different value than SCIM.
- In the SAML Attribute mapping step, map the email attribute to Basic Information → Primary email.
- Save all changes.

**2. Force a full re-sync**

An incremental sync does not update existing records after a mapping change. In the app's Auto-provisioning settings, temporarily suspend provisioning and then re-enable it, which syncs everyone assigned. To re-provision individual records instead, remove the affected people from the app assignment and add them back. Watch the provisioning logs for errors, and confirm that emails match the SAML format before asking anyone to retry. The same full re-sync is needed when a person's primary email changes.

**3. Verify**

Check a sample of provisioned people: their emails in the provisioning log should match the format SSO sends. Ask an affected person to clear browser cookies for claude.ai and log in via SSO. They should arrive directly in the organization's workspace with no error. If SCIM shows the updated email and login still fails, look for rogue free organizations or ghost accounts (seats provisioned under the wrong email).